Two kinds of organization cannot validate a GitHub-hosted plugin marketplace through the API: Claude Platform organizations, also called Claude Console organizations, and any organization with HIPAA readiness enabled. Access is reserved for Claude Enterprise organizations. The rule comes from the Plugins API as a whole, so it also applies to its Validate Plugin Marketplace Repository endpoint, which tests whether a marketplace would sync into claude.ai.